Priya builds a remote MCP server for a recipe-costing app used by restaurant managers. In testing she notices that Claude asks at sign-in for every permission her service lists, although she wants it to ask for a narrower set. Her first idea is to delete entries from the published list.

A more direct control exists. OAuth permissions are called scopes, and Claude chooses them in a set order. When the server's `401` response includes a `scope` parameter in its `WWW-Authenticate` header, that parameter controls which scopes Claude requests. When the parameter is missing, Claude requests the scopes that the server's protected resource metadata advertises in `scopes_supported`, which explains what Priya saw. She adds `scope` to the header with the values she wants. Separately, Claude appends `offline_access` if the authorization server metadata lists it in `scopes_supported`.